**We want Claude Desktop to refuse SSH hosts without a working sandbox. Can I push the setting today and update the clients next month?**

Reverse that order. Update your devices before you set `sshHostSandboxUnavailable`, the Claude Desktop key that decides whether an SSH Code session is refused or only warned when the policy's sandbox can't start on the host. Earlier versions of Claude Desktop run sessions as under `warn`, so `refuse` gives you no protection on them. On Windows and Linux, a profile with the key can also turn off their other settings. The configuration changelog gives the versions you need.

If a Claude apps gateway delivers your configuration, update the gateway first as well, because an older gateway doesn't start with the key.